**Q: My Claude Code mod has a command that prints a status summary just for me to glance at. How do I show it without Claude reading it?**

Return `isTextDisplayOnly: true` alongside `text` from the `command.run` hook, the hook that handles your command:

```javascript
on('command.run', { command: 'standup' }, async ($, e) => {
  return { text: 'Summary for the last 1 day(s): ...', isTextDisplayOnly: true }
})
```

Three conditions have to hold for the text to stay hidden. The hook must not call `next`. The `$.command.register` call must leave off `immediate`, the option that lets a command run while Claude is working. Claude Code must also be v2.1.326 or later. If any of these fails, including running on an earlier version, Claude can read the text.